Only one part of the request body is marked for caching in Anthropic's cURL prompt-caching example for the Claude Messages API. The user's instruction is sent unmarked, as a plain string:

```json
"messages": [{"role": "user", "content": "Summarize the key points"}]
```

The large prompt shared between requests is the part with the `cache_control` marker. It appears as one text block inside an array:

```json
"system": [
  {"type": "text", "text": "<large shared prompt...>", "cache_control": {"type": "ephemeral"}}
]
```

The field holding that one-block array is `system`.